Test-driven development, in which tests come first and features are then built to pass them, was not a natural habit for one Rakuten engineer. By his account, Claude Code makes the practice easy, because it produces comprehensive tests instantly and then builds features that pass those tests. The engineer is Diego Mateos, Senior Machine Learning Engineer at Rakuten, quoted in Anthropic's customer case study on the company.